**The retry works, then the user's very next message 400s again. We strip thinking from an in-memory copy of the request. What am I missing? Claude Fable 5.2.**

You aren't persisting the strip. Your next request is rebuilt from storage, which still holds the `thinking` blocks that the Claude API refused, so they go out again. On Claude Fable 5.2 and other models with preserved thinking (where replayed thinking is checked against the conversation that produced it), record every strip so that later requests send the same stripped history.

Treat removal as permanent, too. If a removed block comes back, it invalidates the thinking Claude generated while it was absent, including the reasoning from your successful retry. Write the strip to the store as part of the retry path.